The testdino-sessions skill belongs to the TestDino plugin in the anthropics/claude-plugins-community GitHub repository. Its file, `testdino/skills/testdino-sessions/SKILL.md`, says to use it when a user wants to browse, inspect, create or update exploratory testing sessions in TestDino. The skill covers four tools: `list_sessions`, `get_session`, `create_session` and `update_session`. Its front matter begins with this line:

```yaml
name: testdino-sessions
```